A streaming response can keep delivering keep-alive pings while no model output arrives. Administrators of Claude Desktop on 3P who use the Gateway provider can control the additional time, in seconds, that the app waits in that state. The wait defaults to 300 seconds and can be set to any whole number up to 1,800; values below 300 are out of range. The setting exists from version 1.44121.1 onward and applies to no other inference provider. The app labels it "Stream idle timeout", and its key is `inferenceStreamIdleTimeoutSec`.